To verify every claim in a tax answer, a user can retrieve the passages that the answer cites. The same user can run a fast document search across the connected knowledge base, or go back to their own past research conversations. These three features sit alongside full research in Revax, an AI tax research assistant for accountants and professional tax advisers.